**Experienced with the Claude API, new to Managed Agents. Which MCP problems are fatal when I create a session, as opposed to reported later?**

Two of them stop creation in Claude Managed Agents (beta). The first concerns networking: if the environment uses `limited` networking and the agent declares a Model Context Protocol (MCP) server whose host the environment doesn't allow, the request fails with a 400 error. The second is organizational: an admin has turned off the MCP connector in the Claude Console, a setting that Amazon Bedrock doesn't offer, and the agent has MCP servers.

An unreachable server or a rejected credential belongs to the other group. The session starts regardless and emits a `session.error` event for the affected server.